Adding a tool to a Claude agent raises an immediate question: is the app better with it than it was before? A model migration or a prompt rewrite leaves a developer with the same uncertainty. What settles it is an eval, a set of example inputs that are run through the app and graded. Upcoming changes like these are the typical reason for measuring a Claude app, and `/claude-api build-eval` in the `claude-api` skill is meant for that situation.